Six people work at an indie mobile app studio that has a single Claude organization with no parent above it. One of them builds a small status page and wonders why it never shows teammates logging out or enrolling a laptop.

Such events are account-level activities in the Activity Feed of Claude's Compliance API. They belong to a member's account instead of one organization, so their `organization_id` is `null`. Two conditions govern them. The feed records them only for members whose email domain a parent organization has verified, and only a key for the parent organization returns them. An organization that has no parent does not receive them at all, which explains the studio's empty rows. The status page should leave out account-level types such as `user_logged_out` and `trusted_device_enrolled`.